**Q: I named my Claude Code mod's command `focus`, thinking it would override the built-in one. Now my tool, registered a few lines later, has vanished too. What happened?**

A mod can't take a built-in command's name. `$.command.register` throws in that case, with a message such as `"/focus" refused: it is the built-in /focus`. Claude Code skips a hook that throws, so the rest of your `session.start` hook never ran, and that includes the tool registration.

Type `/` in a session to see the built-in names and pick an unused one. To protect your other setup, register commands last in the hook, or wrap the call in `try` and `catch`:

```javascript
on('session.start', async ($, e, next) => {
  try {
    await $.command.register({ name: 'standup', description: 'Summarize what changed today' })
  } catch (err) {
    // The name was refused, and the hook continues
  }
  return next(e)
})
```